Before shipping a vineyard irrigation planner, a developer hears that shortening a conversation can affect Claude's earlier reasoning. His app summarizes the entire chat at the end of each planning session, waits for the result, and keeps no recent turns.

He can skip the topic. His app uses compaction on demand, the Claude API beta feature (header `compact-2026-09-04`) in which Claude summarizes older turns when the application asks. The conditions that keep thinking valid after it matter only when both of these are true:

1. The application sends thinking blocks back on a model with preserved thinking.
2. It keeps recent turns word for word, or it compacts in the background.

The planner does neither thing in the second item. Should it later keep the last few turns or stop waiting for the summary, while returning thinking blocks on such a model, the conditions start to apply.